Two versions of a voice assistant's settings sit side by side on a team lead's screen, both made-up samples prepared for a review exercise. He wants to know what differs between them before he walks a new hire through the changes.

The Telnyx AI plugin, listed in the Claude marketplace, includes a skill called `assistant-diff` that fits this job. It compares two synthetic Telnyx AI assistant configuration snapshots, meaning sample copies of an assistant's settings, and looks for changes in three places: the model, the tags and the webhook timeout.

Its purpose has a stated limit. The `assistant-diff` skill is for configuration review, not conversation performance. If the team lead later asks how well the assistant handled its conversations, comparing the two snapshots with `assistant-diff` is the wrong approach, because the skill addresses what changed in the settings.